**Q: I'm new to this. All our internal docs live in Guru, and I assumed Guru is one of the servers that come included with Anthropic's Operations plugin. Is it?**

Guru isn't included, but it is listed as an alternative. The Operations plugin, part of Anthropic's knowledge-work-plugins repository, groups tools like this under the knowledge base category, written in plugin files as the placeholder `~~knowledge base`. The included servers for it are Notion and Atlassian (Confluence). Guru and Coda are the other options named. The placeholder stands for whatever knowledge base tool you connect, and any MCP server (the connector between the plugin and a tool) in that category works, so a Guru MCP server can take that place.